Nobody at a three-person wedding-planning assistant company writes admin scripts, and the founder would rather click through a settings screen to add protections to the workspace her venue clients use.

The Claude Console can turn on Enterprise Frontier Safeguards (EFS) for an existing workspace. She opens that workspace's **Data retention** page and selects **Enterprise Frontier Safeguards**. She picks her bucket for both storage settings, picks her key if she uses one, and saves. If the page asks about her end users, she answers as she would when creating an EFS workspace.

This route doesn't work for the Default Workspace or for a workspace on Legacy zero data retention (Legacy ZDR), and a workspace linked to one customer follows separate rules. Since her workspace carries traffic, the venues' user profiles need approval and their IDs must be sent first, because Anthropic can refuse requests without an approved ID once EFS is on.